**I added three repos to my project in Claude Code. Does every task download all three, or only the one it works on?**

All three. In Claude Code Projects (public beta on Pro, Max, Ultra, Team, and Enterprise plans), Claude runs each task as a thread, and every cloud thread clones each repository added to the project. It starts with their code and `CLAUDE.md` loaded, even when the task never touches them.

There are three ways to add a repository to a project:

- In the **New project** dialog
- In **Project settings > Environment**
- By asking Claude in the project conversation to add it to the project

Cloud threads that start from then on include the new repository.